Send to Claude is a checkbox option used when replying to a comment in Claude Docs, the feature for sharing and editing documents directly in Claude. Replying with Send to Claude checked asks Claude for a change, and Claude can then make the edit in the doc. On a shared first-week plan, for example, a hiring manager's comment can be answered this way so that Claude updates the plan.